**The server's error result for a closed call**

The server's error result is the signal to watch for when a tool call gets closed early in a Claude Managed Agents (beta) session with async tools. Closing can happen while the client's code is executing the call, at an interrupt for instance. From then on the server ignores the client's result, yet the client's code carries on running. A self-hosted worker can likewise still run a call that has been closed.